# Troubleshooting: cost totals from the Claude Enterprise Analytics API look low or keep moving

These entries apply to the cost and usage report endpoints of the Claude Enterprise Analytics API (`usage_report`, `cost_report`, `user_usage_report`, and `user_cost_report` under `/v1/organizations/analytics/`). The endpoints are legacy and remain supported.

**The last few hours of the range are nearly empty.** Compare the end of the range with `data_refreshed_at`, a timestamp included in each cost and usage response. Data later than that moment is incomplete, and earlier data is not guaranteed complete either. Omitting `ending_at` often causes this symptom: the default is the earlier of now and 31 days after `starting_at`, and that endpoint of the range can fall after the refresh time.

**This morning's usage has not appeared.** The typical delay is 4 hours or less from the underlying usage, but it might stretch to 24 hours.

**Last month's total differs from the figure stored earlier.** Revisions are expected. Values can change after they first appear, and a month has no fixed closing date that makes it final.

**A product-filtered report fell sharply while the unfiltered total held steady.** Check whether users have started on Chat and Cowork unified, which brings Cowork's features into claude.ai chat. Most of its activity is reported under the product value `chat_cowork_unified`, and a filtered report omits it unless that value is listed. Add it to the filter:

```
products[]=chat&products[]=cowork&products[]=chat_cowork_unified
```

The drop is a reclassification. From the time a user starts with Chat and Cowork unified, their usage leaves the chat and Cowork figures and joins the unified figures, while their earlier days remain under chat or Cowork. Total token usage, total cost, and overall active user counts for the organization are unaffected.